**Member-published plugins on the Inventory tab in Claude**

The **Inventory** tab, part of **Plugins & skills** in **Organization settings**, lists a Claude Team or Enterprise organization's plugins, and that list includes plugins that members published. A member-published plugin appears alongside the organization's other plugins. Its availability, meaning which members get it and how, is set on this tab, and the plugin can be deleted from its menu.